**From your S3 bucket to Anthropic-managed storage, after a delay**

An administrator who detaches a customer-owned Amazon S3 bucket from a Claude workspace shouldn't expect the new destination to apply the moment the Admin API responds. The change takes time. Once it is in effect, new Sealed Safety Data goes to Anthropic-managed storage, except when the workspace returns to Legacy Zero Data Retention (ZDR). The same change means the workspace is no longer on Enterprise Frontier Safeguards (EFS), which is in beta. What triggers all of this is setting `inference_data_privacy.safeguards_storage` to type `internal`.